Helping people move faster is why some model actions go unblocked at Block. For a whole class of everyday work, Bradley Axen told Anthropic in October 2026, blocking the model is not worth it. Axen, Block's Head of AI Capabilities, listed what the company deliberately permits: the model may open pull requests, review code, and run queries against Block's logging systems and analytical databases.